**My `ant` command for Claude Opus 5.6 on Amazon Bedrock works fine. Can I reuse it for Claude Opus 4.6 by changing `--model`?**

Changing the model alone isn't enough. The `ant` CLI sends API version `2026-10-21` by default, and Claude models numbered 4.6 or lower don't support that version on Amazon Bedrock. Requests that send it to those models can return a 400 error. Claude Opus 4.6, Claude Sonnet 4.6 and Claude Haiku 4.5 are all in that group.

To call one of them, pass a request body to `ant` on stdin and set the version field in that body:

```json
"anthropic_version": "bedrock-2023-05-31"
```

For Claude Opus 4.6 with global routing, the inference profile ID to use is `global.anthropic.claude-opus-4-6-v1`.